**I heard `computer_20251124` is dead on Claude Opus 5.5. Do I have to rewrite our Bedrock integration this week?**

That rumor is only partly right, and Amazon Bedrock is the exception. When Claude Opus 5.5 (`claude-opus-5-5`) launched on September 22, 2026, the earlier `computer_20251124` computer use tool kept working on Amazon Bedrock. The break was on the Claude API and on Claude Models on Google Cloud (Google managed). On those two platforms, computer use with Claude Opus 5.5 requires the `computer_toolset_20260801` toolset, and `computer_20251124` returned a 400 error. Your Bedrock integration can stay as it is, but moving that code to either of those platforms means adopting the toolset.